**Q: Which endpoint gives me all the Claude Tag Bundles in my organization?**

Use the List Bundles method of the Claude API, which is part of the beta organization API for Claude Tag. Send a GET request to this path:

```
GET /v1/organizations/claude_tag/bundles
```

The full URL is `https://api.anthropic.com/v1/organizations/claude_tag/bundles`. The method returns the organization's Bundles one page at a time, so a large organization needs several requests to read everything. Keep one exception in mind: a Bundle that Claude Tag manages for itself does not appear in the results. The documented curl example for this beta method sends the header `anthropic-beta: experimental-claude-tag-2026-10-21`.